Two colleagues were checking two projects: one a rewrite in another language, the other a shared library moved to a newer version of the same technology. They wondered where new test inputs would come from in each.

The `/code-modernization:modernize-verify` command in the Code Modernization plugin treats them differently. For a rewrite, Claude reads `cases.json`, `BUSINESS_RULES.md` and the deliberate deviations recorded in the notes. An input that hits a deliberate deviation is a difference for a person to approve, not a defect.

For an uplift, the plugin's word for a same-stack move to a newer version, no rules or cases exist, so Claude reads `DELTA_CATALOG.md` instead. When the uplifted code is a library, one input is one call with one argument set, and the result is saved as one output per call or per site.